**Counting the CRM calls before committing**

Before approving an integration, Priya, a sales operations lead, wants to know how many calls Zoom offers for working with her company's customer records, and whether any of them are being phased out.

The Revenue Accelerator API reference in the partner-built Zoom plugin of `anthropics/knowledge-work-plugins` answers both questions. It groups endpoints by tag, and the CRM (customer relationship management) tag holds 12 operations. Every one of them starts with the `/zra/crm/` prefix on the base URL `https://api.zoom.us/v2`, and none carries the Deprecated mark. That differs from the Deals and Conversations tags, which also contain deprecated `/iq/` paths.

A full address joins the base URL and the path:

```
GET https://api.zoom.us/v2/zra/crm/accounts
```

Scopes are defined per operation, so her developer should check Zoom's API Hub page for each one before implementation.